**The Notion `code` and `equation` blocks**

The `code` block in the Notion API takes text, a language and a caption, while the `equation` block takes a single expression:

```
code:      {rich_text, language, caption}
equation:  {expression}
```

Values for `language` include `bash`, `python`, `javascript`, `json`, `sql` and `plain text`, with about 60 more available. An equation's `expression` is written in KaTeX. Both payloads appear in the API reference of the notion-api skill in Anthropic's claude-tag-plugins repository.